Switching from the API to the claude.ai interface won't halt a member's cloud work in Claude Code. Sessions hosted by Anthropic or in a self-hosted environment stay alive either way, and a routine fired by its schedule or by a GitHub event still opens a new session. An individual piece of work may fail if it overlaps the sign-out or begins shortly afterward, without the session ending. This is true of **Sign out everywhere** and of the beta Claude Enterprise Admin API call `POST /v1/organizations/users/{user_id}/sign_out`.